**Questions and answers: Claude in Charm Industrial's scientific work**

*Which company is this, and what does it use?*
Charm Industrial is a small North American carbon removal company, and the product it uses is the Claude Platform. Anthropic's customer case study lists Charm's industry as "Beneficial Deployments."

*What does the chemistry lab do with Claude?*
Charm's chemists use Claude for two jobs: designing experiments and analyzing results faster. The lab generates thousands of experimental data points, and they need rapid analysis.

*How does Claude help find places to store carbon?*
Site selection depends on geological databases that are fragmented across state and county systems. Charm uses Claude to assemble that data and identify potential carbon storage sites. According to the case study, this dramatically reduces the time required both to evaluate a new site and to prepare permitting documentation.

*What changed for the scientists?*
Kevin Niparko, Charm's Head of Product, said: "We've eliminated much of the routine work that consumed our scientists' time, allowing them to focus on advancing our carbon removal technology."

*Is AI use limited to research teams?*
It is not. Six months before the case study, Charm's leadership launched a company-wide AI initiative. The case study says that employees now actively share AI discoveries in dedicated Slack channels, while teams across the organization experiment with new use cases and learn from each other's successes.